**The "Review step" prompt section in the road trip planner**

"Review step" is the part of the planner agent's prompt that decides when to message the reviewer agent in the road trip planner quickstart (anthropics/claude-quickstarts). The handoff is prompt-triggered: the user never asks for it, and the app sends nothing to start it. The quickstart's `CLAUDE.md` warns that weakening this prompt section makes the review step silently disappear.